Students using a physics homework helper can expand a "see the working" drawer under each answer. In a staging build that calls Claude Opus 5.6 through the Claude API, the answers arrive but the drawer is blank. The developer suspects a rendering bug.

The cause is a model default. Claude 4.7 and later models, including Claude Opus 5.6, return empty thinking text until the request sets `display` to `"summarized"`. An application that shows thinking text has to set `display` when it moves to one of these models.

A second cause of a blank drawer remains after that fix. These models reject extended thinking (`thinking.type` of `"enabled"`) with a 400 error, so the helper uses adaptive thinking (`"adaptive"`), in which Claude thinks when the request calls for it. Some responses may carry no thinking block, and the interface should hide the drawer for those.